**Q: We're a two-person startup with no special verification. An article praised "Mythos Preview" and I'd love to try it. What do I actually put in my code?**

In your case, use `claude-fable-5-2`, which is Claude Fable 5.2. Two facts lead there. First, `claude-mythos-preview` is deprecated (its Claude API retirement date is still to be announced) and its successor is Claude Mythos 5.2, so a request for "mythos preview" resolves to `claude-mythos-5-2`. Second, Claude Mythos 5.2 is restricted to verified organizations, and an organization that is not verified uses Claude Fable 5.2 instead.

A verified organization asking the same question would get a different answer: it should call `claude-mythos-5-2` rather than the preview ID. Fable 5.2 is also the model that "most capable model" resolves to.